A workshop instructor is preparing a terminal demo for a class that builds a fantasy sports recap bot. He likes the `ant` CLI and has pencilled it in for the step where students send their first message to Claude through Amazon Bedrock's `bedrock-mantle` endpoint.

That step needs a different tool, because `ant` does not sign requests for `bedrock-mantle`. Claude in Amazon Bedrock on this endpoint is called with cURL or the SDK. For a terminal exercise, cURL signs the request with options that include `--aws-sigv4 "aws:amz:us-east-1:bedrock-mantle"`. For a coding exercise, the Python SDK offers a client:

```python
from anthropic import AnthropicBedrockMantle

client = AnthropicBedrockMantle(aws_region="us-east-1")
```

The limitation concerns `bedrock-mantle`. Amazon Bedrock's `bedrock-runtime` endpoint, which hosts the `InvokeModel` and `Converse` APIs, can be called from the CLI.